**`in_force` and `null` as attestation states**

`in_force` is the `state` of an attestation that is in effect in the Claude Compliance API security posture response. A `state` of `null` carries the same meaning, and it appears only on manual controls. These two values are the ones that say the attestation currently holds. Any `state` value that a client does not recognize should be read as not in effect. A `null` `state` sits inside an attestation object, so it differs from a `null` `attestation`, where no object is shown.